To add policy checks to the dispatch of Claude Managed Agents sessions, the openshell-policy quickstart plugs a hook into an existing demo. The `../openshell` demo's poller and `on-work.sh` are started on the host with this setting:

```sh
ON_WORK_HOOK=dispatcher/hook.sh
```

The file that does this is `start.sh`, and `make dispatcher` is the command that runs it. Both belong to the directory `managed-agents/self-hosted-sandboxes/openshell-policy` in Anthropic's claude-quickstarts repository on GitHub.